Being able to set a JWT's audience is what qualifies an OpenID Connect (OIDC) provider other than the likes of AWS, Google Cloud, or Kubernetes as a federation issuer for signing in with Claude (beta). You pick the issuer under **Identity provider** on the app's **Client authentication** tab, or add it through **Register a new issuer**. It then gives your back end a short-lived JWT, which shows `auth.claude.com` that your app sent the request. That token is the client assertion.